Seeing port 8400 bound to `127.0.0.1` on a Docker host isn't enough to conclude that a self-hosted Claude Managed Agents server is hidden from neighboring machines. Some older Docker Engine releases let machines on the host's local network reach ports that are published on loopback, which is where the Docker Compose stack publishes this one. Check that the engine is at version 28.3.3 or later. Publishing somewhere other than loopback is a deliberate choice, made in `.env` with `CMA_PUBLISH_ADDRESS`.